An older session still responds but can no longer use tools from its Model Context Protocol (MCP) servers, and a fresh session for the same agent cannot be created at all. Each time the older session begins a turn, it emits `mcp_connection_failed_error` once for every MCP server it has. In Claude Managed Agents (beta), this combination is what happens after an organization admin turns off the MCP connector in the Claude Console. That Console setting does not exist on Amazon Bedrock.